A new technical lead, Jonas, is comparing tools and wants to know whether any of them can measure a codebase against well-known regulatory frameworks and then lay out what to fix. The Opsera DevSecOps plugin, in the Claude plugin marketplace, offers this through a slash command:

```
/compliance-audit
```

The command carries out evidence-based compliance auditing against SOC2, HIPAA, PCI-DSS or ISO 27001. It maps the codebase to these frameworks and assesses how well the code aligns with them. It then produces remediation roadmaps, which are plans for closing the gaps it finds. Jonas would pick whichever of the four standards he wants assessed, and he would need an Opsera account, available on a free trial.